**Finding the ID to use when blocking a connector**

An ID that begins with `mcpd_` identifies a connector's listing in the connector directory. An administrator of a Claude Enterprise organization who holds a Connector Request or a Connector Request Block can read this value from its `directory_connector.id` field. To block that connector with the Claude API's Set Connector Request Block endpoint, part of the beta Connectors API, the ID goes at the end of the URL path `/v1/organizations/connector_request_blocks/`, as the parameter `directory_connector_id`.